Nadia's repository is both a Claude Code plugin and the marketplace that lists it. She points the validator at the root folder and wants to know what is actually being checked.

Given a directory, `claude plugin validate` chooses by what it finds, in this order:

1. `.claude-plugin/marketplace.json`, when it exists
2. Otherwise `.claude-plugin/plugin.json`
3. Otherwise the component files, meaning skills, agents, and commands

Her folder holds both manifests, which is a special case. When a directory has a `.claude-plugin/marketplace.json` and a `.claude-plugin/plugin.json`, Claude Code validates the marketplace and also the plugin's manifest and component files. That combined check requires Claude Code v2.1.289 or later. On such a version, one command from the repository root covers both:

```bash
claude plugin validate .
```